The step that ties a customer-managed encryption key (CMEK) to a workspace is easy to look for in the wrong place. In the Claude Admin API, the association is set on the workspace, so `client.beta.organization.external_keys` is not the accessor to use. A Python script needs two values, the workspace's ID and the external key's ID (which starts with `ekey_`), and sends both in a workspace update.

```python
client.beta.organization.workspaces.update("<workspace-id>", external_key_id="ekey_...")
```